A product counsel gets a message from the sales team: they want software to score incoming leads automatically, and they need to know whether they can go ahead. She wants a consistent yes, no or "yes, if" rather than her gut reaction.

The use-case-triage skill in the ai-governance-legal plugin, part of Anthropic's claude-for-legal GitHub repository, handles this question. It classifies a proposed AI use case against the team's registry, the list of use cases the company has already decided on, as approved, conditional or not approved. It also produces the required conditions and next steps, and it flags cross-plugin handoffs to privacy or product counsel.

```
/ai-governance-legal:use-case-triage "Sales team wants to score leads with AI automatically"
```

Like every output of the plugin, the result is a draft for attorney review, not a legal conclusion.